**Which tool reads the provenance data on code execution media, and why does our transcoded video show nothing?**

Any C2PA-compatible tool can inspect it; the open-source c2patool command-line utility is one option. On the Claude API, supported media that Claude produces in the code execution sandbox carries a Content Credential, a signed manifest in the metadata, when downloaded through the Files API. Run the check on that downloaded file. Your transcoded copy is empty because re-encoding removes the credential, as do format conversion, screenshots, and tools that strip metadata. That limits what the check can tell you: a file that lacks a credential might still have been produced with Claude.